A `github` source in a marketplace entry tells Claude Code which repository holds the plugin, so Claude Code can fetch it independently of where `marketplace.json` is hosted:

```json
{ "name": "my-plugin", "source": { "source": "github", "repo": "owner/repo" } }
```

This matters for URL-based marketplaces, the ones users add by the address of the JSON file. Relative paths fail there, so every entry needs a source Claude Code can fetch on its own, and a GitHub repository is one such source.